The pptx-author component of the Market Researcher plugin in the Claude marketplace produces a .pptx file on disk. It works headless, meaning that it writes the file instead of driving a live PowerPoint document. The component is meant for managed-agent sessions in which no Office app is open.